**We're under ZDR and about to start creating records at `/v1/user_profiles`. Do they vanish after each response the way prompts do?**

They stay. The Claude user profiles API is not eligible for zero data retention (ZDR), so the profile data you send is retained according to standard policy until you delete the profile. Profiles are metadata about your end customers, and they don't contain prompts or outputs.

The API is not a HIPAA-eligible service either. An organization with HIPAA readiness enabled can use user profiles, but PHI (protected health information) must not be included in the profile data it sends.